**Rebuilding the test inputs on every run**

Aiko's notebook asks Claude for a fresh batch of sample AWS tasks each time she presses "run all". She only meant to retest her prompt, yet the generation step repeats again and again.

The Claude Academy course "Claude with Amazon Bedrock" advises saving a generated evaluation dataset, the input examples used to test a prompt, so that it is not regenerated constantly. In Python:

```python
dataset = generate_dataset()
with open("dataset.json", "w") as f:
    json.dump(dataset, f, indent=2)
```

`generate_dataset()` is the course's function that asks Claude for test tasks and returns them as parsed JSON. The `json.dump` call writes them to `dataset.json` with two-space indentation. Aiko can run this cell once and keep the file for her later evaluation runs.